A conversation that looks empty right after you resume it, or after the window reloads, needs only patience in the Claude Code extension for VS Code. Its messages can remain hidden until the conversation's Claude Code process has started, and if startup runs long they are displayed at the 20-second mark. Roughly one second in, the empty area is filled with either `Starting Claude Code…` or `Waiting for your plugins…`.